Yesterday Elif let a sandboxed script in Claude Code use her `~/Datasets` folder when the prompt came up. This morning, in a new session, the script was blocked and she was asked again. A colleague has the opposite complaint: he once said yes for good and now wants the question back.

Both have the folder listed in `sandbox.filesystem.ask` (Claude Code v2.1.354 or later), which holds paths that need approval before sandboxed commands use them. An approval lasts for the current session, which explains Elif's repeat prompt. If the permission prompt offers **always**, she can choose it, and Claude Code saves an allow rule. Her colleague can delete his saved rule in `/permissions`.

The choice to save isn't offered for every entry. An entry written as an object with `"yesLasts": "session"` removes the option to keep the approval for later sessions.